A translational scientist collects blood samples during a trial and hopes to see whether a marker tracks with patient improvement, although the study was not sized for that question. The clinical-trial-protocol skill in Anthropic's life-sciences repository places this under exploratory analyses, section 9.4.9. Biomarker-efficacy correlations use Pearson or Spearman correlation and scatter plots. The same section holds exploratory endpoints, post-hoc subgroup analyses that are clearly labeled as such, responder analyses, dose-response analyses if there are multiple dose levels, and longitudinal analyses such as mixed models for repeated measures and growth curve analyses. All of these generate hypotheses for future studies. They are neither powered nor adjusted for multiplicity, so results are interpreted with caution and the risk of false positives is acknowledged.